**Q: Our client is "Harrow & Sons". I set that as `pres.company` in `pptxgenjs` and now validation fails. Do I have to escape every ampersand in the deck?**

Only in a few places. Anthropic's `pptx` skill (anthropics/skills) says `pptxgenjs` writes `pres.company` and a `defineSlideMaster()` `title` into the XML unescaped. An `&` in either leaves `docProps/app.xml` or the layout unparseable, and the skill's `validate.py` fails. Write `&amp;` there, so the name becomes `"Harrow &amp; Sons"`. If a layout title contains it, use `&amp;` in the matching `masterName` too.

Everything else on the skill's list is escaped for you: the presentation's `title`, `subject` and `author`, section titles, `objectName`, notes and slide text.